**Handling tokenless results in batch-processing code**

Code that processes Claude Message Batch results needs a path for requests that have no token to send back. Two situations call for it. A request may stop early without receiving a token, and a refused request in a batch receives none at all. Both hold even when the request's `params` include `"resumption": {"type": "enabled"}` and the batch was created with `resumption-2026-10-08`, the settings for the Resumable Messages beta.